**100x faster than `SetPixel`: writing Zoom frames with `LockBits`**

100x faster than `SetPixel` is the figure that the Zoom plugin's UI Integration Guide gives for direct memory access through `LockBits`. The Zoom Video SDK WinForms wrapper uses that approach for video frames. A new `Bitmap` in `PixelFormat::Format24bppRgb` is locked with `ImageLockMode::WriteOnly`, and pixel bytes are written through a pointer taken from the locked data:

```cpp
unsigned char* rgbPtr = (unsigned char*)data->Scan0.ToPointer();
```

Once the pixels are in place, `UnlockBits` is called and the bitmap is returned. The method doing this work is `ConvertYUVToBitmap`.